The Day AI Connector for Claude includes four tools related to creating and updating records in Day AI, an AI-Native CRM (customer relationship management system). Its Claude marketplace listing names them as `create_or_update_person_organization`, `create_or_update_opportunity`, `create_or_update_pipeline_stage` and `analyze_before_create_or_update`. The first three are named for the kind of record involved: a person or organization, an opportunity, and a pipeline stage.